**Memo to the person who holds Claude Console access**

Subject: workspace ID requests from developers

Several developers are starting on Claude Models on Google Cloud (Anthropic managed), Anthropic's Claude API offered through our Google Cloud project. Most of them can't open the Claude Console, so they will ask you for the workspace ID. This memo covers what to send and the questions that tend to follow.

**Finding it.** Open Settings > Workspaces in the Claude Console. The value starts with `wrkspc_`. Developers store it in `ANTHROPIC_GOOGLE_CLOUD_WORKSPACE_ID`.

**"My client throws an error."** The SDK clients, which are in beta, raise one when they have no workspace ID and no base URL (`ANTHROPIC_GOOGLE_CLOUD_BASE_URL`). Supplying the ID resolves that case.

**"Does every route use it?"** No. Paths that begin with `/v1/organizations/`, the organization-level routes, work without it, and so do the user profile routes under `/v1/user_profiles`.

**"I'm not using an SDK. Which header takes the ID?"** None does. On this platform the workspace ID is part of the URL, so a hand-built HTTP request must omit `anthropic-workspace-id`. The URL format should be copied from the platform's docs page.

**"Can you send an API key too?"** There are no API keys on this platform, and the Console can't create them for this organization. A raw request drops `x-api-key` and presents a Google access token:

```
Authorization: Bearer <Google access token>
```

The identity behind that token needs `roles/claude.user` on the project.